**Agentic loop: when to pick it over a fixed request-and-follow-up pair**

The agentic loop, a `while` loop that runs tools and returns results until the Claude Messages API's `stop_reason` is no longer `"tool_use"`, is the right choice whenever a task may take more than one tool call. A fixed pair of one request and one follow-up assumes exactly one call. A calendar agent on `claude-opus-5-6` might instead create an event, read the confirmation and then create another. The loop may execute once or several times according to how Claude divides the task, and your code needs no advance knowledge of the count.